**Glossary: five Claude Admin API terms that newcomers misread**

The Admin API lives under `https://api.anthropic.com/v1/organizations/*` and manages the organization rather than sending messages. Accessors below use Python SDK spelling.

**Archive.** This is the removal operation for workspaces, service accounts, federation issuers and federation rules. It is one of three such verbs: members of the organization or of a workspace are taken out with `remove`, and invites with `delete`.

**External key.** The name refers to a customer-managed encryption key (CMEK) as the Admin API represents it, at `/v1/organizations/external_keys`. The accessor `client.beta.organization.external_keys` lists `create` and `validate`. Attachment happens on a second resource: a workspace update that sets `external_key_id`.

**Invite.** An invite to the organization is its own resource and is not managed through the members resource. `/v1/organizations/invites` supports `create`, `list` and `delete`, available as `client.beta.organization.invites` and as `ant beta:organization:invites` in the `ant` CLI.

**OAuth-only.** The label marks resources that an API key cannot reach. `/v1/organizations/service_accounts`, `/v1/organizations/federation_issuers` and `/v1/organizations/federation_rules` carry it, and a request to any of them must present an `org:admin` bearer token.

**Usage and cost analytics.** This beta resource is two separate lists, and it serves Console and Claude Enterprise organizations alike. Usage comes from `/v1/organizations/analytics/usage` through `client.beta.organization.analytics.usage.list`, and cost comes from `/v1/organizations/analytics/cost` through `client.beta.organization.analytics.cost.list`. It shares the `.analytics` accessor with the Claude Enterprise Analytics API but is separate from it. It also differs from the legacy reports, `GET /v1/organizations/usage_report/messages` and `GET /v1/organizations/cost_report`, which remain supported but are absent from the SDKs and need raw HTTP.